# Automatic model switching on Claude Opus: where it runs and why

Anthropic builds the safeguards of each Claude model to match what that model can do. Claude Opus 5.6, Opus 5.5, and Opus 5 are more capable than Opus 4.8 in many areas, so their safeguards reflect those gains. All three run automated safety checks, called classifiers, on every request. Most requests are unaffected, while a narrow set of higher-risk ones are either blocked outright or fall back. In a fallback, Claude re-runs the request on a less capable model in the same conversation, which is called automatic model switching.

## Products with the same behavior

Nine products handle automatic switching identically for these three models:

- Claude on the web
- Claude Mobile
- Claude Desktop
- Claude Cowork
- Claude Code
- Claude Design
- Claude for Microsoft 365
- Claude Tag
- Claude Science

Someone who has seen a switch on Opus 5.5 in Claude Desktop can expect the same mechanism in Claude Design or Claude Tag. Switching is enabled the first time a user selects one of the three models, and it stays on until the user turns it off.

## The exception

The Claude API does not follow this pattern. Automatic switching is inactive by default there, so a developer should not assume that API requests to Opus 5.6, Opus 5.5, or Opus 5 will fall back the way a conversation in the apps or Claude Code does.

## Other model families

Because safeguards are matched to capability, the Opus rules should not be assumed to describe Claude Fable models. The Claude Help Center explains Fable separately, in the article "Why Claude switched models in your conversation with Fable models."